One of the coaches on a weight management program hears that her company is building an AI system and wonders whether it is meant to take her job. At Wondr Health, the system is called Wonda, and Anthropic's case study describes it as an AI-powered coaching layer that extends the company's human coaches rather than replacing them. Wondr built it to bring its program to more people, working with Blank Metal, an AI-native engineering firm, across a three-sprint engagement. Wonda is powered by Claude through Amazon Bedrock. When the case study was published, the first phase had been built and tested and was heading into a beta rollout. That phase reshapes onboarding, which the case study calls one of the most critical moments in the program.